**How to start, check and stop the Python MCP chatbot client**

These steps apply to the example `client.py` in the Model Context Protocol (MCP) docs (2026-07-28 version), which needs Python 3.11 or higher, `uv`, and the Python MCP SDK 2.4.0 or higher.

**1. Launch it with the server's command.** The form is:

```bash
uv run client.py <server_command> [args...]
```

`main()` hands `sys.argv[1:]` to `connect_to_server`. If you leave the command off, it prints the usage line and exits with status 1.

**2. Test the connection, with or without a key.** The client connects before it looks at `ANTHROPIC_API_KEY`. With no key set you still see the server's tools listed, followed by a hint to set the key, but the chat loop does not start.

```python
client = MCPClient()
try:
    await client.connect_to_server(sys.argv[1:])

    api_key = os.getenv("ANTHROPIC_API_KEY")
    if not api_key:
        print("\nNo ANTHROPIC_API_KEY found. To query these tools with Claude, set your API key:")
        print("  export ANTHROPIC_API_KEY=your-api-key-here")
        return

    await client.chat_loop()
finally:
    await client.cleanup()
```

**3. Chat.** With the key in place, type questions at the `Query:` prompt. Entering `clear` empties `self.messages`, so the conversation is forgotten. A blank line is skipped.

**4. Leave.** Typing `quit` ends the loop, and so does end of input, which arrives as `EOFError`. The `finally` block above then runs `cleanup()`, whose one line is `await self.exit_stack.aclose()`. Ctrl-C exits immediately, because the entry point calls `signal.signal(signal.SIGINT, signal.SIG_DFL)` before `asyncio.run(main())`. Without that line, Python would wait on the thread that is blocked in `input()`.